**The Permissions setting of a scheduled task**

**Permissions** is the setting where a user picks the permission mode of a scheduled task in the Claude tab of Claude Desktop on third-party (3P). A scheduled task is a prompt that the app runs at times the user sets. Where the organization has set the `autoModeEnabled` key to `true`, the user can choose **Auto** or **Manual** there, both when creating the task and when editing it later. **Auto** needs a model that supports it.